Storm nights are busy for a snow-plow dispatch firm, and its engineer wants the agents' street notes exchanged more often. The firm runs workers in three languages, so she needs the right unit for each.

On self-hosted Claude Managed Agents (beta), `EnvironmentWorker` has an option for the shortest gap between two syncs of a memory store. It defaults to 15 seconds, and 5 seconds is the lowest allowed setting. Ten seconds is written this way:

| SDK | Option | Value |
| --- | --- | --- |
| Python | `memory_sync_interval` | `10` |
| TypeScript | `memorySyncIntervalMs` | `10_000` |
| Go | `MemorySyncInterval` | `10 * time.Second` |

The value is a minimum gap and not a schedule, because the worker checks it only after sandbox tool calls. Lowering it produces more memory store requests.